**I assumed any API key from our organization could bill a linked customer. Mine gets `403 user_profile_not_billable`. Why?**

That assumption is the problem. Linked billing on the Claude API (beta), which charges a request to a customer's Claude organization, accepts two credentials: the operator service account chosen for your OAuth app, or a customer's access token. Everything else is refused with this error.

An API key that isn't bound to a service account is one such credential. A service account that operates no OAuth app is another, and that includes an operator that you have since replaced. Change the request so that it authenticates with one of the two accepted credentials. Asking the customer to link again doesn't fix this cause.